An interrupted consultation in Claude Managed Agents (beta) doesn't fail the agent's turn, and neither does a failed one; the agent receives a generic notice that the consultation failed and keeps going. How far a `user.interrupt` reaches depends on its target. At session level, it terminates the advisor thread and no advice is delivered. Addressed to the advisor thread through `session_thread_id` (Java `sessionThreadId`, PHP `sessionThreadID`, C# and Go `SessionThreadID`), it abandons that single consultation only. Advisor models, which give the primary thread guidance, aren't offered on Amazon Bedrock.